An engineer at a robotics company emails in-house counsel Priya a write-up of a new gripper mechanism. Priya has to decide whether it deserves further spending, needs more questions, or should be turned down.

Anthropic's ip-legal plugin, also called the IP Counsel plugin, includes a skill for this first decision. The plugin lives in the GitHub repository anthropics/claude-for-legal, and the skill is named `invention-intake`. It gives an incoming invention disclosure, meaning an inventor's description of what they made, a first-pass screen. The purpose is triage among three paths: pursue a prior-art search and patent counsel review, investigate further, or decline.

Priya starts it with the slash command and pastes or describes the disclosure after it:

```
/ip-legal:invention-intake
```

The result helps her route the disclosure. It is a screen and does not amount to a patentability opinion.